**Decision guide: which Claude Code control stops which kind of plugin**

Plugins reach Claude Code by several routes, and each has its own control. `strictKnownMarketplaces` is the managed allowlist of marketplace sources, and `blockedMarketplaces` is the managed blocklist.

**To shut out all marketplaces**, set `strictKnownMarketplaces` to `[]`. The official marketplace is locked out with the rest.

**To stop plugins synced from claude.ai**, use a different control. Claude Code downloads these from each user's account and not from a marketplace, so the empty allowlist leaves them alone. Turning off the organization's **Plugins and skills** setting on claude.ai stops them. If that setting should stay on, set `syncClaudeAiPlugins` to `false` in managed settings (v2.1.273 or later), which stops them in terminal sessions.

**To allow or block a marketplace hosted on claude.ai**, add a `hostPattern` entry that matches `claude.ai` to the allowlist or the blocklist. Both lists match such marketplaces by host, and this needs v2.1.273 or later. On the allowlist, the entry lets in the organization's claude.ai marketplaces and the claude.ai default marketplaces. It doesn't let in a marketplace built from a member's own claude.ai uploads, or one whose scope claude.ai didn't state.

**To decide on skills-directory plugins**, which are folders with a `.claude-plugin/plugin.json` under `~/.claude/skills/` or a project's `.claude/skills/`, consider three cases:

- With `{ "source": "skills-dir" }` in `blockedMarketplaces`, they stop loading from both locations.
- With any allowlist set, they keep loading only if the allowlist includes that same entry, which matches no marketplace.
- With any customization type locked by `strictPluginOnlyCustomization`, they stop whether or not the allowlist has the entry.

A plain skill, a `SKILL.md` without the manifest, isn't subject to the allowlist.